Skiers ask a resort-comparison bot about snow depth at three mountains, and `claude-opus-5-6` seems to fetch them in three separate turns. The developer doesn't know where to start looking.

Claude 4 and later models make parallel tool calls (several `tool_use` blocks in one response) by default when a request benefits from them. When that isn't happening in the Messages API, four checks apply:

1. **Tool result formatting.** This is the most common issue. All `tool_result` blocks for one turn go in a single user message.
2. **Weak prompting.** The default might not be enough, and a stronger system prompt can tell Claude to prioritize parallel calls.
3. **Measurement.** Among messages that call tools, the average number of calls should exceed 1.0.
4. **Dependent calls.** If calls in a batch rely on each other, return `is_error: true` for failed or skipped ones, and ask for independent batches only.